**Size and makeup of the MCP Core Maintainer group**

The Core Maintainer group, which provides project-wide technical leadership for the Model Context Protocol (MCP), is kept small. Rather than adding members, it delegates to Maintainers, WG Leads (who lead working groups) and IG Facilitators (who lead interest groups). When Core Maintainers evaluate candidates, they consider whether the group reflects the breadth of MCP adoption, which includes enterprise adopters that run MCP in production.